**The Pre-Delivery QA Checklist in the `/validate-data` Skill**

The data plugin in Anthropic's knowledge-work-plugins GitHub repository includes a skill called validate-data, invoked as `/validate-data`, which reviews an analysis before it goes to stakeholders. Part of that review is a pre-delivery QA checklist with four groups of checks: data quality, calculation, reasonableness and presentation.

Calculation checks ask whether the numbers were computed correctly. Among them, the GROUP BY clause must include every non-aggregated column, and the level of aggregation must match the analysis grain, meaning the unit that each row of the result represents. A rate or percentage must be divided by the right denominator, and that denominator must not be zero. Periods being compared must be of the same length, and a partial period must be either excluded or noted.

Reasonableness checks ask whether the results are believable. There are five. Magnitude means that numbers lie in a plausible range: revenue isn't negative, and percentages sit between 0 and 100%. Trend continuity means that a time series has no unexplained jumps or drops. Cross-reference means that key numbers match dashboards, previous reports or finance data. Order of magnitude means that total revenue is in the right ballpark and user counts match known figures. Edge cases cover the boundaries: empty segments, zero-activity periods and new entities.

Presentation checks ask whether a reader will understand the work correctly. Bar charts start at zero, axes carry labels, and scales stay consistent across panels. Numbers show appropriate precision, consistent currency and percentage formatting, and thousands separators where needed. A title states the insight, not just the metric, and date ranges are specified. Known limitations and assumptions are written out explicitly, and the documentation lets someone else recreate the analysis.